Five nulls and one populated list are the expected result when a fresh Slack channel is set up for Claude with nothing but instructions:

```json
"sources": {
  "enabled": null,
  "instructions": [
    {
      "type": "slack_channel",
      "slack_channel_id": "slch_011CZkZmRt4vNq8sHbYw2KdX"
    }
  ],
  "model": null,
  "environment_id": null,
  "guest_policy": null,
  "reply_mode": null
}
```

The list entry points at the channel itself, which is where the instructions were stored. The same five fields are `null` in the response's `settings` object too. This output comes from channel setup in the Claude Tag API, the Claude Enterprise-only beta for Claude Tag (Claude as a Slack teammate).